**Prompt review: museum guide on Claude Sonnet 5.6**

The prompt below was submitted for a museum app built on the Claude API with Claude Sonnet 5.6 (`claude-sonnet-5-6`). A visitor photographs an exhibit placard and asks about it.

```text
You are a museum guide. The visitor sends a photo of a placard.
Explain the exhibit.
```

**Model fit: approved.** Image processing and multilingual tasks are among the areas where current Claude models, Sonnet 5.6 included, excel. Both apply here, since placards arrive as photos and visitors ask in many languages. Long-context handling is another listed strength, which will matter if we later attach the full exhibition catalogue.

**Length: change requested.** Claude Sonnet 5.6 gives engaging responses suited to rich, human-like interaction. That style is right for our seated "talk to a curator" mode. A visitor walking between rooms wants something briefer, and this prompt says nothing about length. Prompt engineering, meaning deliberate wording of the instructions, is the way to steer the model toward shorter output:

```text
You are a museum guide. The visitor sends a photo of a placard
while walking. Explain the exhibit in two sentences, in the
language the visitor used.
```

**Reading before the next draft.** Anthropic's Prompting best practices guide contains both general guidance and model-specific guidance. Please look at the two kinds, because we have fixed on one model.

**Testing.** Try the original and revised wording in the Claude Console at https://platform.claude.com/, where prompts can be crafted and tested directly in the browser. Attach sample responses from each version when you resubmit.